**Can I trigger `/claude-api` on my Claude Code session through Remote Control? I assumed it worked there like anywhere else.**

That assumption no longer holds. Claude Code 2.1.285 changed `/claude-api` so that it can no longer be run from Remote Control clients. If you reach a Claude Code session through a Remote Control client on version 2.1.285 or later, that command is unavailable from the client. The changelog entry names Remote Control clients as the place where the command is blocked and gives no reason for the change.